A front-end engineer named Tomás has inherited a half-built Zoom App with two blank credential lines. He doesn't know where the values live, and he wonders whether both can go into the code that ships to the browser. The partner-built Zoom plugin in Anthropic's knowledge-work-plugins repository covers both points in its Zoom Apps SDK environment variables reference. For `ZOOM_APP_CLIENT_ID` and `ZOOM_APP_CLIENT_SECRET` alike, the path is Zoom Marketplace -> your Zoom App -> App Credentials. Both variables are required, and they do different jobs: the client ID is used for OAuth and app identity, while the client secret is used for the OAuth token exchange. The reference attaches a warning to the second one: "Keep `ZOOM_APP_CLIENT_SECRET` server-side only." Tomás copies both values from App Credentials and places the secret in his server's environment, leaving it out of the browser code.